**Q: MCP tunnels: released or preview?**

That depends on the product. MCP tunnels, which give Claude a path to Model Context Protocol (MCP) servers inside a private network, are available in Claude Enterprise. On Claude Platform, they are in research preview.

The way you get access differs too. Claude Enterprise covers your organization's members who work in claude.ai, and you ask your Anthropic account team for access. Claude Platform covers apps and agents that you build with the Messages API or Claude Managed Agents, and you request access to the research preview before using tunnels there.